**Retrospective: how one agent outgrew its tool list**

An engineering team ran an assistant on the Claude API with `claude-opus-5-6` and connected it, one service at a time, to GitHub, Slack, Sentry, Grafana and Splunk. Every tool definition (a name, a description and an input schema) was loaded into the context window at the start of each request.

*What went wrong.* Two costs grew along with the library. The first was context: a typical multiserver setup of those five services can consume about 55k tokens in definitions before any work begins. The second was accuracy. Claude's ability to pick the right tool degrades once more than 30–50 tools are available, and the assistant had passed that range.

*What the team changed.* It adopted the tool search tool, a stable feature available on Claude 4.5 and later models and built for catalogs of hundreds or thousands of tools. With it, Claude searches tool names, descriptions, argument names and argument descriptions, and loads only the definitions that it needs. Tool search typically reduces definition overhead by over 85 percent, since a given request brings in only the 3–5 tools that it calls for. Because Claude chooses from a focused set, selection accuracy stays high even across thousands of tools.

*What the team misread at first.* One engineer assumed that marking a tool with `defer_loading: true` meant the definition could be dropped from the request. The flag governs only what enters Claude's context: a deferred tool stays out until Claude discovers it through search. Its full definition still belongs in the `tools` array, and the engineer put the removed definitions back.